**After a significant edit to a skill**

You have just rewritten a large part of your custom skill's instructions, or changed the description Claude uses to decide when to load it. Before editing further, give Claude a real request of the kind the skill is meant for and see how the skill performs. Repeating this after every significant edit is the skill-writing practice known as testing after each change.